Cloud sandboxes host the tools and code of Claude Managed Agents sessions. Each is a Linux container, isolated and running on infrastructure that Anthropic manages. While working in its sandbox, the agent draws on the agent toolset, a set of built-in tools with these eight members:

- bash
- read
- write
- edit
- glob
- grep
- web fetch
- web search

The sandbox is the place where execution happens, and the toolset is what the agent uses there.